`stat` and `sha256sum` check the remote server and Claude Code preinstalled on a Linux host for Claude Desktop SSH remote sessions. Sign in as an SSH user, start `sh`, set `HELPER` and `CODE` to the two installed versions, and run:

```bash
P=/usr/libexec/claude-desktop-ssh
stat -c '%U:%G %a %n' / /usr /usr/libexec "$P" "$P/srv" "$P/srv/${HELPER:?}" "$P/srv/${HELPER:?}/server" "$P/ccd-cli" "$P/ccd-cli/${CODE:?}"
sha256sum "$P/srv/${HELPER:?}/server" "$P/ccd-cli/${CODE:?}"
```

Every `stat` line must start with `root:root` and show mode `755` or `555`. A stricter mode on `/`, `/usr` or `/usr/libexec` is fine as long as SSH users can enter the folder. The checksums must equal those kept from the download. If a line differs, run neither file, correct it and check again.